**Do Claude subagents have to match the main agent's model?**

*Question:* I assumed that concurrent subagents must use the same model and effort setting as my main Claude API agent. If they don't, how do I compare options? By timing the subagent?

**Answer:** They are a separate choice. A subagent is its own request with its own context, so pick its model and its effort setting to suit the subtask it handles. For the comparison, timing the subagent alone is the wrong measure. Judge each option on the whole task: total seconds, final quality and total cost. A setting that makes one subagent look quick or cheap counts as an improvement only if the complete task, main agent included, comes out better on those measures.